**A first request to Claude on Foundry with an API key (Python)**

Saying "Hello!" to `claude-sonnet-5-6` through Foundry takes two steps in the Anthropic Python SDK. First comes a client that holds the API key and the Foundry resource name, created from the `AnthropicFoundry` class. Second comes the request, which carries the model name, a `max_tokens` value of 1024 and the user's message. The method that performs this second step is `client.messages.create`.

```python
from anthropic import AnthropicFoundry

# step 1: the client
client = AnthropicFoundry(
    api_key="...",
    resource="my-resource",
)

# step 2: the request
message = client.messages.create(
    model="claude-sonnet-5-6",
    max_tokens=1024,
    messages=[{"role": "user", "content": "Hello!"}],
)
```